**A latency budget on a model that always thinks**

A chat feature with a tight response-time target can't switch thinking off when its Claude model has thinking always on; the attempt fails with a 400 `invalid_request_error`:

```text
"thinking.type.disabled" is not supported for this model. Use "thinking.type.adaptive" and to minimize thinking, set "output_config.effort" to "low".
```

Delete the `thinking` field (spelled `Thinking` in C# and Go), which gives adaptive thinking. Then lower the effort level to bring down latency or cost. The parameter for that is `output_config.effort`.